Claude Haiku 5.5 is the model to try when a Claude support chatbot remains too slow after its effort level has been lowered. The order matters: reducing effort is the first step toward faster replies, and the switch to Claude Haiku 5.5 follows if retrieval-augmented generation (RAG), tool use or long prompts still hold responses up. Claude Haiku 5.5 reaches its highest speed at `low` effort, a level that suits chat and short tool tasks.